When the user is away, `/claude-api latency-optimize` (the claude-api skill's latency workflow for Claude API applications) works in a copy of the project. The copy lives in a temporary directory that the session can already write to, and a new branch is not used as a substitute. Each change is made and timed there, so the application's own files stay as they were. All changes come back as patch files, and that includes the code written for timing.